**Three paragraphs streamed, then a decline**

A writing tool has already shown three paragraphs from a Claude API stream when the request is declined. Those paragraphs are incomplete and should be thrown away. Had the decline come before any output, there would have been nothing to throw away, and in either case the request uses up rate limit. The tool learns what happened from the `message_delta` event, whose `delta` carries `stop_details` and a `stop_reason` of `"refusal"`. The blocks it must drop are the response's `content`.